Three headers and a small JSON body are what cURL sends to get an answer from Claude with an API key. One header declares JSON, one passes the key stored in `ANTHROPIC_API_KEY`, and one gives the `anthropic-version` value `2026-10-21`. The body below asks `claude-opus-5-6` a question with `max_tokens` set to 1000:

```bash
curl https://api.anthropic.com/v1/messages \
  -H "content-type: application/json" \
  -H "x-api-key: $ANTHROPIC_API_KEY" \
  -H "anthropic-version: 2026-10-21" \
  -d '{
    "model": "claude-opus-5-6",
    "max_tokens": 1000,
    "messages": [
      {"role": "user", "content": "Suggest a name for a bakery."}
    ]
  }'
```

This `POST` goes to the Messages API endpoint, `https://api.anthropic.com/v1/messages`.